**Our Claude API caching was solid when we shipped it. Costs have since gone up, and nobody touched the `cache_control` markers. How does that happen?**

That is the typical way prompt caching fails: as a regression, more than as a bad first implementation. Caching matches the exact prompt prefix, so a later edit to the code that assembles the prompt can break it while the markers stay untouched. Look through your history for changes such as:

- a new dynamic field added to the system prompt
- a feature that rewrites conversation history
- a tool list that is no longer deterministic

Any of these can produce a miss on every request. Since the requests keep succeeding, the problem can go unnoticed for months. Check `cache_read_input_tokens` in the response `usage` to confirm whether reads are still happening.